**The fix reported success, and the error came back**

Chloé, a front-end developer on a Mac, kept seeing that the background service did not respond when she opened Claude Code background sessions in agent view, the research-preview screen that lists them. She stopped the supervisor, the process that runs those sessions, saw `stopped`, and ran `claude agents`. The same error returned.

On macOS or Linux with Claude Code older than v2.1.300, the next step is to update and then repeat both commands:

```bash
claude update
claude daemon stop --any --keep-workers
claude agents
```

`--keep-workers` keeps her background sessions running through the restart. She should run `claude agents` within about a minute of the old supervisor ending, because on macOS and Linux the sessions stop without a supervisor after that.